**Sharing projects through the Claude Community**

The Claude Community page invites people to share projects that they have built with Claude. A shared project is considered for a feature in one of two places: Claude's social channels or its marketing. Anthropic's wording is "to be considered for a feature," so sharing a project puts it up for consideration and does not by itself mean it will be featured.